When Python code needs the contents of a Claude Files API download right away, it can skip `write_to_file` and keep the data in memory. For text, call `file_content.text()`; for bytes, call `file_content.read()`. Writing `file_content.text` without parentheses refers to the method and does not call it. Only output from skills or the code execution tool is downloadable. `client.files` requires SDK 0.124.0 or newer without a beta header, and Amazon Bedrock and Google Vertex AI lack the Files API.

```python
import anthropic

client = anthropic.Anthropic()

file_content = client.files.download("file_011CNha8iCJcU1wXNR6q4V8w")
print(file_content.text())
```